A team hoping to cut token usage by dropping fetched pages from Claude API responses will see no change, since Claude works from the code execution output and not from those nested blocks. The team will also keep seeing complete pages whenever Claude called web fetch directly or a code execution call paused partway. The API returns those results whole because the application must be able to send them back in its following request. Both behaviors are the boundaries of `"response_inclusion": "excluded"`, a web fetch setting on `web_fetch_20260318` and later.